**Q: What does "substitute solution" mean in the competitive-brief skill? Examples would help.**

In the competitive-brief skill of Anthropic's product-management plugin (GitHub repository anthropics/knowledge-work-plugins), substitute solutions are entirely different ways that users solve the underlying need. Three examples are given. A user might hire a person instead of buying software. A user might rely on a general-purpose tool, such as Excel or email, in place of a specialized one. Or the process might be outsourced entirely. Substitutes form the fourth level of the competitive set that the skill defines, listed after direct, indirect and adjacent competitors.